Five platforms carried a new model on September 22, 2026: Claude in Microsoft Foundry, Claude Models on Google Cloud (Google managed), Claude Platform on AWS, Claude in Amazon Bedrock, and the Claude API. It was made for knowledge work and long-running agentic coding. Its adaptive thinking was always on, its output could reach 128k tokens, and its context window held 1M tokens. That model was Claude Opus 5.5, with the ID `claude-opus-5-5`.